# Self-test: Security posture in claude.ai and the Compliance API

Security posture rates an organization's Claude settings against Anthropic's recommended controls. An attestation is a person's recorded statement about a control. Try each question before reading its answer.

**1. You are in claude.ai Organization settings looking for "Security Center". Which sidebar item do you click?**
Click **Security posture**. "Security Center" is the heading of the page that opens, not the label in the sidebar.

**2. Name the two ordinary ways a control becomes `failed`.**
It misses its recommended value, or someone attests it as Failed (`control_failed`).

**3. An automatic control, one that Security posture checks by itself, fails its check. An administrator attests it as Completed. What does the Compliance API's current-results endpoint report?**
It reports `failed`. In the response, a Completed attestation does not lift an automatic control whose check fails.

**4. A control comes back as `descriptive`. Will an attestation give it a rating?**
No. Descriptive means unrated, and the control stays unrated after an attestation.

**5. Which controls receive `descriptive`?**
Three groups do: information-only controls, controls that do not apply, and controls that could not be read.

**6. An attestation is saved on March 1 and is given an end date. What is the date?**
May 30. Security posture sets the end date at the moment of saving, 90 days after the save.

**7. Must every attestation have an end date?**
No. The person saving it can choose to save without one, and then it has none.